**Q: How is a tool search result represented when I pass it in a Claude Messages API request, and what does a failure look like?**

The block has `type: "tool_search_tool_result"`, a `tool_use_id`, an optional `cache_control` and a `content` with two possible forms. A `tool_search_tool_search_result` holds a `tool_references` array. A `tool_search_tool_result_error` holds an `error_code` and an optional `error_message` that can be null. The four codes are `invalid_tool_input`, `unavailable`, `too_many_requests` and `execution_time_exceeded`.

```json
{
  "type": "tool_search_tool_result",
  "tool_use_id": "<tool use id>",
  "content": {
    "type": "tool_search_tool_result_error",
    "error_code": "unavailable"
  }
}
```

The inner `type` value tells the two forms apart.